After a structured outputs call in the Claude C# SDK, the typed object is found on the response's content blocks. Suppose `client.Messages.Create<ContactInfo>()` was used so that Claude's JSON follows the schema of a `ContactInfo` record. A LINQ chain walks `response.Content`, asks each block for its parsed value, keeps the values of the wanted type, and takes the first one or the default. The per-block accessor in that chain is `Parsed()`.

```csharp
var contact = response.Content
    .Select(block => block.Parsed())
    .OfType<ContactInfo>()
    .FirstOrDefault();
```